The operations director of an ad agency cares less about how impressive a demo looks than about how often a job comes back finished. He asks what changed, in numbers, when Magnific changed the model behind its agent.

Magnific, the AI creative platform, measured three things in its first evaluation round after switching Magnific Agent to Claude. The share of multi-step tasks completed fully end to end rose from 18% to 45%, which is 2.5x more. The average share of steps completed rose from 77% to 91%. The share of tasks where the user got what they wanted rose from 68% to 82%.

All three figures come from Magnific's own evaluation and compare the Claude-based agent with its previous setup. Anthropic's case study adds that more briefs now come back as finished work, without manual rescue.